A new hire, Elena, is working through the Claude Platform 101 course when a step tells her to get an API key. Her company reaches Claude through its Google Cloud project, and nobody has a key to give her.

She can skip the step. Claude Models on Google Cloud (Anthropic managed) doesn't use API keys, since she signs in with Google credentials, and it bills through Google Cloud. Any step in a Claude API sample or course that gets a key, stores a key or checks for credit doesn't apply. For Python samples she swaps the import and replaces `anthropic.Anthropic()` with `AnthropicGoogleCloud()`.

Claude Code courses, such as Claude Code 101 and Claude Code in action, have a similar exception. She passes over steps that log in to an Anthropic account, because Claude Code reaches Claude through her project.